Running `/resume` in Claude Code, Felix, a technical writer, sees an inconsistent list. One row reads `style-guide`, another is a short summary, and a third is a sentence he typed himself. He also finds an extra row from the day he tried an alternative outline.

The session picker labels each row with the first of these that exists: the name the user set, the AI-generated session title, a conversation summary, or one of the user's prompts. A name Felix sets therefore takes priority, and he can add one by highlighting a row and pressing `Ctrl+R`.

The extra row is a branch, a copy of a conversation that leaves the original intact. Sessions created with `/branch` or `--fork-session` get their own session IDs and appear as separate rows, so he can resume either one.